Personal connectors in Claude Tag stay under the control of the user who owns them. These are tools connected to the user's own Claude account and used for requests in a Slack channel. The user decides what Claude reaches and what the channel sees, the same as when using connectors in a direct message. A connector can be disconnected by the user at any time.